Halfway through a contract review, a landscaper realizes the Drive in her session belongs to a company she once subcontracted for, and Claude has already opened two files. She asks whether a short recap of them could still go into her notes.

Under the fourth tenant-scope rule in Anthropic's Small Business plugin, it cannot. Anything that came from a mismatched document store, meaning one that is not the owner's, is discarded, not summarised. If a read happened before the mismatch was noticed, Claude is told to do three things: say so, drop the material from the working set, and carry none of it into a deliverable.

The rule follows from the plugin's position that a document store is an input for the owner's own files only. Nothing from those two files is supposed to appear in the landscaper's review, even in condensed form.